The audio guide app for a city museum assembles every request the same way: house rules first, visitor questions after. Its developer puts those rules, such as "keep answers short enough to hear while walking," into the first slot of the `messages` array with `role` `"system"`, and the Claude Messages API refuses the request.

Mid-conversation system messages, which are `role: "system"` entries inside `messages`, exist for instructions that become relevant partway through a conversation. One that carries content cannot be the first entry in `messages`. Rules that hold from the very first question belong in the top-level `system` field, which sits ahead of every message. The relevant request fields for Claude Opus 5.5 look like this in JSON:

```json
{
  "model": "claude-opus-5-5",
  "system": "Keep answers short enough to hear while walking.",
  "messages": [
    {"role": "user", "content": "Who painted the ceiling in this hall?"}
  ]
}
```